**Q: I do a lot of my UI work in Magic Patterns and I keep switching tabs to ask Claude about it. Is there a way to work on those designs without leaving Claude?**

Yes. The Claude marketplace has a Magic Patterns plugin, listed at claude.com/marketplace/plugins/magic-patterns, and its stated purpose is to let you discuss and iterate on Magic Patterns designs directly from Claude. The listing has an "Add to Claude" link for adding it. It names two activities: discussing a design, meaning talking it over in conversation, and iterating on it, meaning revising it. Both happen from Claude's side. Magic Patterns itself is described on the listing as an AI agent specialized in frontend design.